A release manager added a Claude Code step to her CI pipeline. She wants it to start without the hooks, saved memory notes and project instruction file that happen to sit on the build machine or in the repository.

The `--bare` flag fits CI and other scripted environments. Added to a non-interactive `claude -p` command, it makes Claude Code start without loading your hooks, auto memory or `CLAUDE.md`:

```bash
claude --bare -p "Summarize this project"
```

Bare mode also skips auto-discovery of skills, custom commands, subagents and MCP servers, which reduces startup time. Claude Code still reads settings files and their permission rules. Without `--bare`, `claude -p` runs the hooks in a project's `.claude/settings.json` and connects the MCP servers in its `.mcp.json`, even in a folder that was never trusted, with no trust dialog or approval prompt.